Every few months, someone new on a museum audio-guide team proposes sending its Claude API requests through the Batch API, and every time a veteran has to explain that visitors are standing in a gallery waiting for the answer.

The cost profile and plan from a `/claude-api cost-optimize` pass puts that reasoning on record. It states the starting assumptions (scope, quality bar and baseline), gives the token profile, and lists each chosen lever, meaning each way of cutting spend, with the measured expectation it carries. It also lists the levers deliberately skipped and why, including any dropped because the team's platform doesn't offer them. For the audio guide, the skipped list would say that batching was passed over because a user is waiting on each response, so the next engineer doesn't reopen the question.